**Claude Desktop on 3P: data handling at the endpoint**

Claude Desktop on third-party (3P) is the deployment mode that routes all model inference through a provider the organization configures. It has no single data-handling policy for conversation content that has reached the inference endpoint, because handling from that point depends on the configured provider. With Google Cloud's Agent Platform, Google Cloud governs data handling. With Amazon Bedrock, Amazon Bedrock governs it.